**Thread budgeting: what occupies which executor in the Anthropic Java SDK**

To reason about capacity in an asynchronous Claude API application, list each kind of work and ask what it holds. A client has two executors that matter here. The *completion executor* drives async calls. The `streamHandlerExecutor` runs the handlers of async streams.

| Work | Runs on |
| --- | --- |
| Starting an async request | Completion executor |
| Processing its response | Completion executor |
| Callback chained before completion, as with `thenApply` | Completion executor |
| Callback attached once the future is complete | The thread attaching it |
| `Async`-suffixed callback, as with `thenApplyAsync` | Not the completion executor |
| Async stream handler | `streamHandlerExecutor` |

**The default ceiling.** The completion executor has up to 64 threads unless it is replaced. Suppose 64 `thenApply` callbacks are each waiting on something slow. The next piece of work runs on the thread that submits it, so the thread that made a call can block, and so can one of the HTTP client's threads. Blocking callbacks compete with request starts and response handling for the same 64 threads.

**The cost of a stream.** An async stream keeps its `streamHandlerExecutor` thread until the stream ends, not just while a chunk is being handled.

**Why the budgets stay separate.** Imagine one pool of eight threads passed to both `completionExecutor` and `streamHandlerExecutor`. Eight open streams would hold all eight threads, leaving none to start requests, process responses or run callbacks, and every other async call would be delayed. For this reason the same bounded executor should not be given to both settings.